**What comes back after I create an organization invite?**

The Claude API's Create Invite endpoint (`POST /v1/organizations/invites`, beta organization API) returns a `BetaOrganizationInvite` object with ten fields. `type` is always `"invite"`, and `id` identifies the invite, for example `invite_015gWxCN9Hfg2QhZwTK7Mdeu`. `email` and `role` describe the person being invited and their organization role, while `status` gives the invite's state, such as `pending`. Three fields carry times: `invited_at` for creation, `expires_at` for expiry, and `accepted_at` for acceptance, which can be null. `created_by` records who sent the invite, or null if the sender isn't recorded. `rbac_group_ids` lists the RBAC groups to assign on acceptance, and is `[]` when there are none.